Revoking a certificate is not always the answer when a Claude Enterprise MCP tunnel already has two unrevoked certificate authorities (CAs), its maximum. An unfinished replacement whose setup didn't halt at the limit needs no extra room and goes on with the recorded old fingerprint. Failing that, two clusters or first hosts that each depend on one CA mean that an install has to be removed. Revoking an unused certificate covers the remaining situations. After a halt at the limit, make room, then resume from **Run setup** with that same old fingerprint instead of beginning again.